A tutoring agency director discovers that her lesson-planning vendor publishes clean developer documentation, and she asks Claude to write a custom link against it. The build-connector skill in Anthropic's Small Business plugin doesn't take that route. By the skill's own rule, a vendor's documented API is context on what is technically possible and never a path to hand-build against. Its discovery file puts the point this way: "Documented API or not, this never stops the search — it's context for what you'll say next, never a build path." Whether Claude finds an API or finds none, it continues to the next discovery section, which checks whether the system can email a report or drop a CSV on a schedule.